**What Claude gets back when a refund was never approved**

Claude may ask for a refund while the approval is still pending, since async tools on the Claude Messages API let it act while another call is running. A safely built tool then looks up the approval by the refund's ID, finds nothing, and reports failure through this field on the `tool_result` block:

```json
"status": "failed"
```

The tool accepts nothing beyond the ID, so the decision rests on the approval that the code looks up. A tool named `issue_refund` illustrates the pattern.